A freelance consultant is writing a proposal to reduce Claude API spend for a client's car-rental damage-report tool. It would be persuasive to promise an exact percentage, lifted from the savings expected for each lever.

Those expectations, as given in the claude-api skill's `cost-optimize` workflow, come from Anthropic's published runs. They indicate the direction of each effect and its rough size. They are directional, not guarantees, and they were not measured on this client's damage reports.

The proposal can fairly use them to say which levers look promising and roughly how much they might matter, marked as estimates. A committed figure has to wait for validation on the client's own workload: apply one change at a time against the project's eval, keep or revert it, and record the resulting cost per completed task. That measured number is the one the consultant can put in writing.